The value `managed-agents-2026-04-01` is the beta header that a developer needs in order to control which tool calls a Claude Managed Agents agent may run. Beta status holds regardless of the model chosen for the agent, and the Managed Agents API keeps this control always on. The feature is called permission policies, and its policy types are `auto`, `always_ask` and `always_allow`.